`default_config` and `configs` divide the settings of the built-in agent toolset in Claude Managed Agents. The toolset is the entry with type `agent_toolset_20260401` in an agent's `tools` list. Its `default_config` holds the toolset's defaults, here enabled with the permission policy `{"type": "auto"}`. Each item in `configs` names one tool and sets it individually. This Python entry leaves the toolset enabled and switches off `web_fetch` and `web_search`:

```python
{
    "type": "agent_toolset_20260401",
    "default_config": {"enabled": True, "permission_policy": {"type": "auto"}},
    "configs": [
        {"name": "web_fetch", "enabled": False},
        {"name": "web_search", "enabled": False},
    ],
}
```

It goes in the `tools` argument of `client.beta.agents.create` in the Python SDK.